**I'm looking at my workspace's settings and see nowhere to register a bucket**

*Setting up Enterprise Frontier Safeguards for the first time. Am I in the wrong place? And do I need a key ready too?*

You're one level too low. Cloud resources for Enterprise Frontier Safeguards (beta) get added for the organization: open the [Data retention](https://platform.claude.com/data-controls/retention) page in the Claude Console and choose **Organization** at the top. Buckets and encryption keys are both added from that view, and setup needs the Organization Admin role.

Only the bucket is required. Your own encryption key is optional, and a workspace without one uses an Anthropic-managed key, so you can go ahead without preparing a key.